Delegation to subagents by Claude Fable 5.2 varies with two things: the harness (the software that runs the model as an agent) and the tasks it is given. A subagent is another agent to which the model passes part of its work. In an agentic coding product whose prompts invite delegation, Claude Fable 5.2 delegates readily. That matters for budgeting, because subagents can make up a large part of what a session costs.